After enabling the sandbox in Claude Code, a new hire assumes that Claude's commands can see only the project folder. Then a sandboxed script prints a file from his home directory, while another fails to save to a sibling folder.

Both results match the defaults. Claude Code's sandboxed commands can read most of the filesystem, and that includes credential files that aren't hidden by default. Writing is narrower. Sandboxed commands can write to paths such as the working directory, the per-user temp directory, `/tmp/claude`, and any directory added with `--add-dir`, `/add-dir`, or `permissions.additionalDirectories`. To make the sibling folder writable, he can add it with `/add-dir`. To widen or narrow access path by path, he uses the arrays in the `sandbox.filesystem` setting, for example `denyRead` to hide a file or `allowWrite` to open a directory for writing.